**Blameless review: a test setting shipped too early**

*Background.* Our research assistant uses Claude Opus 5.5 on the Claude API. Preserved thinking ties each `thinking` block to the conversation that produced it. A behavior field, set to `drop_block` or `error`, decides whether a mismatched block is dropped or the request fails.

*What happened.* An engineer copied `drop_block` from a replay script into the production request builder. The field opts requests into enforcement one at a time, which is what lets a replayed test be checked while live traffic stays untouched. In shared code it enforced every request carrying it, and each conversation with an existing history edit lost its reasoning at once. With `error`, those conversations would have failed.

*Cause of the edits.* A background job summarizes history and swaps the summary in later. Every turn produced above the swap point then fails the check, and this scheme has no client-side append-only form without the `compact-2026-09-04` beta.

*Actions.*
1. Keep the field out of production code until the history edits are fixed.
2. Send the check's header alone and log `thinking_mismatch_allowed` entries. On models without default enforcement this locates edits and leaves the model's input unchanged. The entries are a lower bound on what `drop_block` would remove.
3. Run the current harness with `drop_block` in the eval runner's configuration only, to learn what the scheme costs. A compaction rewrite is not assumed.
4. Measure the beta's append-only on-demand compaction the same way, using step 3 as the before number, and record the decision.